**Q: I'm about to ask Claude for a bookshelf design and I tend to ramble. What details matter, can I show it my napkin drawing, and how long will I wait?**

Give Claude 3D Builds (beta on Pro, Max, and Ultra plans) three things: the object's purpose, any sizes it must fit, and how you plan to make it. For a bookshelf, that could be "fits under my window, 48 inches wide and 28 inches tall, and I have a saw and a drill." Your napkin drawing is welcome, because you can attach a photo or sketch. Claude may come back with a few questions, for instance about your printer or tools. Expect a first design to take several minutes, and a complex one to take longer.